The Engineering lead is the coordinator in an engineering-team pattern for Claude Managed Agents (beta) multiagent sessions. It makes the code change itself. Next, in parallel, it sends the changed paths and invariants to three Concurrency reviewer threads and sends the module path and test command to a Test writer. When findings arrive, the lead merges and de-duplicates them, checks each against the code before acting, applies fixes and has the Test writer re-run. Design decisions and the final summary stay with the lead. One rostered reviewer agent supplies all three threads, since an agent can be spawned many times.